**I saw a "Verified" label on the Tinysend plugin in the Claude marketplace. That means Anthropic confirmed who the developer is, right?**

That's correct. The Tinysend plugin, which lets you write, send and follow tinysend newsletters from Claude, carries the Verified developer tier on its Claude marketplace listing. The marketplace explains the tier this way: "Verified plugins come from developers whose identity Anthropic has verified." The label is therefore a statement about the developer's identity. For Tinysend, the listing names the maker as system operator, so the badge tells you that Anthropic has verified the identity of the developer behind that plugin.